A developer at a meeting-notes company splits client setup over two days. On Monday she saves a token from AWS in her notes, planning to connect the client's Amazon Bedrock project to its Anthropic record on Tuesday.

That token will be too old. In Enterprise Frontier Safeguards (EFS), which keeps retained Claude prompts and responses in customer-controlled storage, linking a Bedrock project to a user profile (the record identifying the end customer to Anthropic) requires a new application token for the project. It lasts about an hour. She requests it with the AWS CLI, where `PROJECT_ID` holds the project's ID:

```bash
aws bedrock start-trusted-access-program-project-application \
  --program-identifier anthropic-efs \
  --project-identifier "$PROJECT_ID" \
  --region us-east-1
```

The response contains `applicationToken`, which she stores in the `APPLICATION_TOKEN` environment variable. Given the short lifetime, she should run the command on Tuesday, shortly before sending the link request.